An inbox filter for messages from Anthropic is how the owner of a yoga-studio booking tool plans to learn whether his connector passed review for quick registration in Claude. The filter won't catch the verdict.

Anthropic doesn't email the result of a review for sign-up from your connector, a beta feature of Signing in with Claude. The status appears in the Claude Console, in the **Sign-up with Claude** column of the connector's row on the OAuth app's **Settings** tab:

- **Test link only:** the **Continue with Claude** dialog box appears only on the test page.
- **In review:** Anthropic is reviewing the connector.
- **Live:** the dialog box reaches users within about 2 hours. Test from the listing as soon as it appears.
- **Not approved:** Anthropic support can say why, and the review can be requested again.